Hana, a high school chemistry teacher, can explain exactly how she likes lab worksheets laid out, but she has no interest in writing instruction files for an AI tool. She would rather talk it through and have the thing built for her.

The option for her is **Create with Claude**, found in the **Add** menu on the plugins page of claude.ai or the Claude desktop app. It builds a plugin, which packages skills, commands, and connectors. Selecting it starts a new conversation, or a new Cowork task in the desktop app, with a request to create a plugin already filled in. Hana sends that request herself to get going. This choice suits anyone who can describe the task the plugin should handle but doesn't want to write skill files.